Halfway through a cost-cutting project for a pet-care Q&A service on Claude, a developer wants to get the "final check" done early. She proposes one eval pass today, on the cases she has been tuning against, while prompt edits are still landing.

The timing, the run count and the cases all need to change. In an eval-driven cost-reduction search, the final effort re-sample comes after the prompt climb, the loop of prompt edits on a frozen model. If the follow-up test of one cheaper model-and-effort combination promoted that cheaper cell, the re-sample waits for the promotion too and centers on the new point.

The re-sample uses n>=3 runs around the chosen effort, because a single pass can swing several points on sampling alone. It uses held-out cases if any exist. This run doubles as the pre-registered confirm of model, prompt and effort together.